Greeting card verses for an online print shop start from saved multi-message templates on the shop's server. The Java storefront converts a whole template for Claude in one call. A contractor writing the PHP kiosk version can't tell whether to pass the full list or one item at a time.

Those templates are Model Context Protocol (MCP) prompts, and the Anthropic SDK's client-side helper turns their messages into Claude API message format. Three languages take `messages`: TypeScript `mcpMessages(messages)`, C# `BetaMcp.Messages(messages)` and Java `BetaMcp.mcpMessages(messages)`. Four take a single `message`: Python `mcp_message(message)`, Go `mcp.ToMessage(message)`, PHP `BetaMcp::message($message)` and Ruby `Anthropic::Mcp.message(message)`.

So the PHP kiosk calls `BetaMcp::message($message)` once for each message in the prompt. Python follows the same pattern, after importing `mcp_message` from `anthropic.lib.tools.mcp`:

```python
prompt = await mcp_client.get_prompt(name="my-prompt")
messages = [mcp_message(message) for message in prompt.messages]
```